`findSimpleIcon` looks up a company's brand icon in S&P Global's funding-digest skill (anthropics/financial-services). It loops over exports of the `simple-icons` npm package whose keys start with `si`, compares each `title` with the company name case-insensitively, retries after stripping a trailing AI, Inc., Corp. or Ltd., and returns null if nothing matches.

```javascript
const si = require('simple-icons');

function findSimpleIcon(companyName) {
    // Try exact match first
    for (const [key, val] of Object.entries(si)) {
        if (!key.startsWith('si') || !val || !val.title) continue;
        if (val.title.toLowerCase() === companyName.toLowerCase()) return val;
    }
    // Try without common suffixes (AI, Inc., Corp.)
    const stripped = companyName.replace(/\s*(AI|Inc\.?|Corp\.?|Ltd\.?)$/i, '').trim();
    if (stripped !== companyName) {
        for (const [key, val] of Object.entries(si)) {
            if (!key.startsWith('si') || !val || !val.title) continue;
            if (val.title.toLowerCase() === stripped.toLowerCase()) return val;
        }
    }
    return null;
}
```